**Why a policy helper run can fail because of its path**

A relative path, or one with a `.` or `..` segment in it, causes a Claude Code policy helper run to fail. The policy helper is the executable an administrator deploys to compute managed settings. On Windows the run also fails if the location is neither a drive-letter path nor a UNC path, or if it lacks the `.exe` ending. A value such as `/usr/local/bin/claude-policy` satisfies the non-Windows requirements because it is absolute and normalized. The setting to check is `policyHelper.path`:

```json
{"policyHelper": {"path": "/usr/local/bin/claude-policy"}}
```